**The `trace` value for plugin eval graders**

`trace` is a value for a `regex` grader's `target` or an `llm` grader's `focus` in `claude plugin eval` (Claude Code v2.1.269 or later). It shows the session as JSON, one message per line. A `regex` grader sees every message, while an `llm` judge sees only the first 12 and the last 12. Quotes and newlines inside the trace are JSON-escaped, so a regex matches `\"` rather than `"`.

```yaml
---
type: regex
pattern: CHANGELOG
target: trace
---
```